# How to turn on the 1M context window for Claude Desktop through an LLM gateway

Use this procedure once per model when your provider serves the model with a 1M-token context window but Claude Desktop sessions assume only 200K tokens for it.

**1. Declare the larger window.** The method depends on where the app gets its model list.

- Models listed in `inferenceModels`: set a larger context window for the model.
- Models that the app discovers from your gateway: mark the model as supporting 1M tokens in the gateway's model list, and also set `modelPrefer1mContext`.

**2. Let the beta header through.** If you used `supports1m` or marked the model in the gateway's list, configure the gateway to accept this value in the `anthropic-beta` request header:

```
context-1m-2025-08-07
```

**3. Verify with real traffic.** Open a new session that uses the 1M window, then read the gateway's logs. Requests with more than 200K input tokens should succeed. If step 2 applied to you, check as well that the logged requests carry `context-1m-2025-08-07`.

**Exception for a Claude apps gateway.** The `desktop` block of a Claude apps gateway policy does not accept `inferenceModels`. Because `behavesAs` and `prefer1m` are set on individual models in that list, neither is available there. Administrators of a Claude apps gateway should use its own guidance, titled "Extended context in Claude Desktop", instead.